**Which `ChatOptions` properties does `AsIChatClient()` drop in C# v13?**

*I'm auditing our shared options builder before the upgrade and only had `Temperature` on my list.*

Add two more. In v13 of the Anthropic C# SDK (the `Anthropic` package at 13.0.0, the first version to use Claude API version `2026-10-21`), the `IChatClient` adapters that you get from `AsIChatClient()` ignore three sampling options:

- `ChatOptions.Temperature`
- `ChatOptions.TopK`
- `ChatOptions.TopP`

Any value that your builder assigns to one of them has no effect on a call made through those adapters. If the builder serves only Claude through `AsIChatClient()`, you can delete the three assignments.